The Yardi Virtuoso plugin for Claude lists five tools in the Claude marketplace. Their exact names are:

```
rfm_connectai_create_work_order
rfm_connectai_search_work_orders
rfm_workorder_mark_work_order_as_complete
vn_mcpframework_get_autocomplete
vn_mcpframework_list_autocomplete_types
```

The first three names begin with `rfm_` and refer to work orders. The last two begin with `vn_mcpframework_` and refer to autocomplete.